**One failed MCP login is not the session's only attempt**

A Claude Managed Agents session whose vault held an invalid credential for an MCP (Model Context Protocol) server gets another try at authenticating. The first failure does not block creation of the session and is surfaced through `session.error`. A new attempt follows once the session has gone idle and starts running again. In event terms, the trigger to look for is the next `session.status_idle` -> `session.status_running` transition.